A founder preparing to price a funding round sees one average multiple for her public peers and asks what the best-regarded ones trade at. An average alone cannot tell her. The comps-analysis skill in Anthropic's anthropics/financial-services repository has Claude include quartiles in a comparable company analysis because, in its words, "They show distribution, not just average."

Quartiles are cut points that split a ranked set of values into four parts. The skill uses the upper and lower ones, written for an example range as:

```
- 75th Percentile: =QUARTILE(B7:B9,3)
- 25th Percentile: =QUARTILE(B7:B9,1)
```

According to the skill, a 75th percentile multiple tells the reader what "premium" companies trade at. For the founder's question, the relevant figure is the 75th percentile row under a valuation multiple such as EV/Revenue, which is enterprise value divided by revenue.